Imagine a security setting that applies to linked organizations A, B, and C, changed from the settings page of B. In the Compliance API Activity Feed, B holds the original entry, such as `org_sso_toggled`, while A and C each get a copy. Authentication events are routed by membership instead: `user_logged_out` and successful sign-ins reach the organizations the member belongs to, and `sso_login_failed` or `magic_link_login_failed` reach those of the member who has the email address involved.